The thinking `display` setting on the Claude API can change between requests without costing a prompt cache hit: tools, the system prompt and messages all stay cached. Three other changes are equally safe. One is setting a value to its default. Another is appending per-message effort, which is effort set on a message instead of at the top level. The third is adding guidance to the latest user message.